Oksana sells handmade candles through a Horoshop (Хорошоп) online store and spends her evenings on orders and prices. She would like to handle that work by typing requests in a chat, but she doesn't want anything in her shop altered without her agreement.

Store Manager for Horoshop by MakeBox, a plugin listed in the Claude marketplace, is meant for this case. According to its listing, it lets a seller manage a Horoshop store from chat, and the seller stays in control of edits: "You approve every change." Oksana can get it through the "Add to Claude" link on the listing. After that, when she asks for a price edit or an order update, the change needs her approval.